**How to send a message thread turn by hand in Python**

Message threads (beta) let the Claude Messages API hold a conversation on the server briefly, so later requests carry only new messages. You can use them without the SDK's thread helper.

1. Call the ordinary `client.beta.messages.create` and list `message-threads-2026-08-12` in `betas`. With cURL, that value goes in the `anthropic-beta` header. Every request of the thread needs both the beta and a `thread` field.

2. Open the thread with a create request that holds the whole conversation. In the snippets below, `SYSTEM` is your system prompt, `history` is the list of earlier messages that you keep, and `new_messages` is this turn's input.

```python
reply = client.beta.messages.create(
    model="claude-opus-5-6", max_tokens=16000, cache_control={"type": "ephemeral"},
    system=SYSTEM,
    messages=history + new_messages,
    thread={"type": "create"},
    betas=["message-threads-2026-08-12"],
)
```

The same request shape serves for a replay, which means resending everything in a new thread when the old one can't be continued.

3. After the call succeeds, save the turn. The code below applies to any reply that is not a refusal.

```python
history.extend(new_messages)
history.append({"role": "assistant", "content": reply.content})
previous_id = reply.id
```

4. On the next turn, send a continue request that points at the saved id:

```python
reply = client.beta.messages.create(
    model="claude-opus-5-6", max_tokens=16000, cache_control={"type": "ephemeral"},
    messages=new_messages,
    thread={"type": "continue", "previous_message_id": previous_id},
    betas=["message-threads-2026-08-12"],
)
```

Here `messages` contains only what is new, and neither `system` nor `tools` appears. The values of `model`, `max_tokens` and the top-level `cache_control` match the create request. Repeat step 3 after each successful continue request, so that the next turn always refers to the latest response.